**Pub/Sub notifications on EFS buckets (Google Cloud)**

Pub/Sub notifications on a Cloud Storage bucket keep a platform from missing a Safety Case to review or a Safety Notice. They apply to platforms that serve Claude to their own end customers on Google Cloud with Enterprise Frontier Safeguards (EFS), a beta feature. Enable the Pub/Sub service in the bucket's project, then create two notifications on each EFS bucket, one per prefix:

```bash
gcloud services enable pubsub.googleapis.com --project=BUCKET_PROJECT_ID

gcloud storage buckets notifications create gs://YOUR_BUCKET \
  --topic=efs-cases --event-types=OBJECT_FINALIZE \
  --object-prefix=review-cases/ --project=BUCKET_PROJECT_ID

gcloud storage buckets notifications create gs://YOUR_BUCKET \
  --topic=efs-cases --event-types=OBJECT_FINALIZE \
  --object-prefix=review-notices/ --project=BUCKET_PROJECT_ID
```